**Three Anthropic org IDs are floating around: our internal org, our customer-traffic org, and the customer's own org. Which one goes on their EFS key?**

Use the ID of your customer-traffic organization. For a key that a customer holds under Enterprise Frontier Safeguards (EFS) on Claude Platform, the organization ID identifies the platform's organization that carries its customers' traffic. Your internal organization is the wrong one. So is the customer's own Anthropic organization, even where a cloud key guide asks them for "your" organization ID.

To find the value, open the organization settings page in the Claude Console (`https://platform.claude.com/settings/organization`) for that organization. Take the UUID and leave off the `org_` prefix. That bare UUID replaces each `<ORGANIZATION_UUID>` placeholder in the `customer-key-setup.md` template you send.